**Running the agent's tools on our own servers**

*We'd prefer bash commands and file writes to execute on machines we operate. The Claude Managed Agents example says `"type": "cloud"`. Is there another route?*

Yes, a self-hosted sandbox. In Claude Managed Agents (beta), the environment is the configuration for where sessions run, and it can be either an Anthropic-managed cloud sandbox or a self-hosted sandbox on your own infrastructure.

The quickstart takes the cloud option, shown here in the Python SDK:

```python
environment = client.beta.environments.create(
    name="quickstart-env",
    config={
        "type": "cloud",
        "networking": {"type": "limited", "allow_package_managers": True},
    },
)
```

Since you want the agent's tools to run on your infrastructure, the self-hosted sandbox is the alternative to evaluate. The choice belongs to the environment, which is separate from the agent definition that holds the model, system prompt and tools.